**How to prepare Claude Cowork for a new-role intake**

These steps get Claude Cowork ready to interview you about an open role (the intake) and write the role spec.

1. **Add the Human Resources plugin if you can.** It includes recruiting skills as a starting point. If your admin manages plugins and this one isn't available yet, skip the step, because the prompt in step 5 runs without it.

2. **Connect your tools.** Go to Customize → Connectors in Cowork. Connectors let Cowork work directly with your systems, and permissions and access remain under your control.

3. **Set a working folder.** Drag your role spec template, leveling guide, and team charter into a single folder on your machine and point Cowork at it. A folder named `Hiring / Senior-PM-Growth` might hold:

```
role-spec-template.docx
leveling-guide-2026.pdf
growth-team-charter.docx
```

Cowork consults these files during the intake and saves the finished spec to the same folder.

4. **Create a project if you hire often.** Make a Cowork project from the parent Hiring folder so that your templates and instructions stay attached.

5. **Paste the prompt.**

```
I'm opening a new role on my team. Walk me through the intake: what this person will own, the must-have versus nice-to-have skills, the level and reporting line, and what good looks like at 90 days. Push back where I'm vague. Then write the role spec in our standard format and list what's still open for the recruiter.
```

The phrase "our standard format" depends on step 3. With the template and leveling guide in the working folder, the format and the level definition carry the same meaning for every manager who runs this prompt.